**Q: Is there a way to run my TikTok ad account from inside Claude?**

Yes. TikTok Ads by Markifact is a plugin in the Claude marketplace, listed at claude.com/marketplace/plugins/tiktok-ads-by-markifact, and its purpose is to let you create, manage and report on TikTok Ads in Claude. Those three verbs cover the plugin's scope as Markifact describes it: setting up new advertising, adjusting what already runs, and getting reports on it. Markifact's listing says the work is done through its TikTok Ads MCP, and that each change waits for you to approve it before it goes through. To find it, look for "TikTok Ads by Markifact" among the Claude marketplace plugins.